Dozens of throwaway test runs have piled up while a developer tuned an agent that formats sheet music for a choir app. His plan for tidying up is to leave them alone and assume the records will clear themselves eventually.

That plan will not remove them. In Claude Managed Agents (beta), each run is a session, and sessions are stateful resources whose transcripts persist until you delete them. Finishing a run or ignoring it leaves the transcript in place. To get rid of the test transcripts, he has to delete them.

A workable habit is to record the ID of every experimental session when it starts. In the Python SDK, sessions are started like this:

```python
session = client.beta.sessions.create(
    agent=agent.id,
    environment_id=environment.id,
)
```

With a list of those sessions, he knows which transcripts to delete once tuning is over.